**Q: Our Claude add-in rollout for Office is misbehaving. Is there anything in Anthropic's admin tooling that helps with troubleshooting?**

Yes. The claude-for-msft-365-install plugin, in Anthropic's anthropics/financial-services repository, includes a `debug` command (`commands/debug.md`) that has Claude help an enterprise admin diagnose deployment problems with the Claude for Office add-in. The command tells Claude to ask what's wrong before doing anything else, then route by symptom. It covers six cases: users still see old config after a manifest update, the add-in shows "Connection failed", the add-in doesn't appear in Excel or PowerPoint at all, you want to test a manifest locally by sideloading it, the sign-in popup fails or loops (routed to admin consent), or you need the browser console through devtools.